**The session opened without errors, so my tunneled MCP server must be connected, right?**

Test it before concluding that. In the Claude Managed Agents session, ask the agent to use one of the tools that the MCP server provides. If the server behind your tunnel is a wiki, for example, name one of its tools in your message and ask the agent to run it.

A working connection produces a tool call followed by that call's result. If the agent can't reach the server, turn to the troubleshooting guidance for MCP tunnels. MCP tunnels on Claude Platform are a research preview feature that routes traffic to MCP servers running in your private network.